**`/vim` in Claude Code (removed)**

`/vim` was removed from Claude Code in v2.1.92, so it is no longer the way to change editing modes. Vim editing itself is still available. To toggle between Vim and Normal editing modes, run `/config` and change the Editor mode setting there.

```
/config
```